**What common shapes do simple Claude Code slash commands take?**

The simple examples in the command-development skill of Anthropic's plugin-dev plugin name seven key patterns, each paired with a suggested use:

1. Read-only analysis suits code review, documentation and analysis.
2. Git operations cover repository status and commit analysis.
3. A single argument fits file operations and targeted actions.
4. Multiple arguments serve workflows, deployments and comparisons.
5. Fast execution is for simple, repetitive commands.
6. File comparison supports diff analysis and migration planning.
7. Context gathering is meant for informed decision making.

The patterns rely on a small set of features: the frontmatter fields `allowed-tools`, `argument-hint` and `model`, positional arguments such as `$1`, `@` file references, and embedded bash commands.